**`spend_summary` is null on some increase requests. Why?**

*Claude Enterprise, Spend Limits API.*

Check the request's `status` first. On `approved` and `denied` requests, `spend_summary` is `null`, so resolved requests never include it.

The field exists to help an admin decide. A `pending` request, one still awaiting admin action, normally carries a live `spend_summary` holding the member's current effective spend limit (the limit that actually applies to them) and their period-to-date spend. "Normally" matters here: even a pending request can return `null` when the summary couldn't be computed. Any review screen you build on `GET /v1/organizations/spend_limit_increase_requests` should therefore handle a missing summary in all three states.